Tomás freelances for five clients, each with a separate repository. In every one he pastes the same paragraph into Claude Code, describing how he likes his uncommitted changes summarized. He doesn't want to add files to his clients' code just to avoid the pasting.

A personal skill in Claude Code fits. A skill is a folder containing a `SKILL.md` file with instructions, and a personal one lives under the home directory at `~/.claude/skills/<skill-name>/SKILL.md`:

```bash
mkdir -p ~/.claude/skills/summarize-changes
```

Tomás saves his instructions as `~/.claude/skills/summarize-changes/SKILL.md`. The skill then loads in all of his projects on that machine, and he can run it with `/summarize-changes`. One limit applies: personal skills don't load in Cowork or cloud sessions. For those, the skills that load include the ones enabled for his claude.ai account.